**My hook never fires for a plugin's MCP tools**

*I have a Claude Code hook matcher set to `mcp__database-tools__.*`. The `database-tools` server comes from a plugin called `my-plugin`, its tools run fine, and my hook does nothing.*

The matcher uses the bare server key, and a matcher written that way never fires for a plugin-bundled MCP (Model Context Protocol) server. Tools from such a server carry the plugin name too, in the form `mcp__plugin_<plugin-name>_<server-name>__<tool-name>`. For a `query` tool on your server, match this:

```
mcp__plugin_my-plugin_database-tools__query
```

Use the full name in the other places that reference the tool as well: permission rules, a skill's `allowed-tools` list, and a subagent's `tools` field.